The Research Only workflow of the clinical-trial-protocol-skill, in Anthropic's anthropics/life-sciences repository, executes two steps, each defined in a subskill file, a markdown file of instructions:

- Step 0: `references/00-initialize-intervention.md`, which collects intervention information
- Step 1: `references/01-research-protocols.md`, which covers clinical research and FDA guidance

Claude is told to read a subskill file when its step is ready to execute and not before. A step that the metadata already marks as complete is skipped with the message "✓ Step [X] already complete".